# Reading your server's records after a shadow mode run

Picture the log of an AI security server that ran in Inference hooks shadow mode for a Claude Enterprise organization, with beta file checks on. Shadow mode suits policy tuning: the server gets live traffic and returns its usual verdicts, yet a request still reaches the model after a deny or when the server is unreachable. Each file entry below shows the Microsoft Purview label answer from `file.sensitivity_labels.type`.

**`found`, empty `labels`.** This is not proof of a clean file. The list can be empty or incomplete, so a document with no matching `label_id` may still carry one of your labels. Check that empty lists went to your policy for unlabeled files.

**`not_applicable` on an image.** Anthropic doesn't read labels from that type, so labels reveal nothing. The verdict must come from other frame fields, plus the content if you send it. A ZIP file holding a labeled document can show this answer too.

**`unreadable` on a workbook.** Here the file can hold a label, but Anthropic couldn't read one. A person can bring this about, for example through encryption.

**A run of `not_checked`.** The read was skipped or didn't finish. Causes include slow or failed reads, a pause in the beta label reads, and files built to break the read. Once you enforce, a deny will refuse some harmless files, while an allow will pass labeled files in all those situations.

**A denied tool call.** With **Validate tool calls** on, tool call frames arrive in shadow mode, and no tool call is blocked.

**A member reports a refused upload.** With **Check files** on, a few files are refused even in shadow mode, for example when Anthropic can't read the organization's settings.